**Q: I'm a Max subscriber using Opus 4.6 in Claude Code. The default effort is `medium`, isn't it?**

That was the earlier default. Claude Code 2.1.117 raised the default effort level from `medium` to `high` for Pro and Max subscribers on two models, Opus 4.6 and Sonnet 4.6. Effort is the level that tunes speed against intelligence, and the `/effort` command adjusts it. Anthropic's changelog entry reads: "Default effort for Pro/Max subscribers on Opus 4.6 and Sonnet 4.6 is now `high` (was `medium`)". The entry is limited to those two plans and those two models, so it doesn't tell you the default for any other plan or model version.